**Tool recaps: delete them from the system prompt**

A tool recap is system prompt text that restates which tools exist and what they do. On the Claude API it is redundant, because tool schemas already render into the request, so the recap only inflates the prefix. Deleting it makes the prefix smaller. Since the deletion edits `system`, it is best applied to new conversations where possible. A conversation already in flight would pay for a restarted cache.